**Q: I pictured an official MCP extension as a code library. What is it really, and is there a required writing style if I draft one?**

It is a document. SEP-2133, the Model Context Protocol (MCP) proposal created on 2025-01-21, defined an official extension as a versioned specification document within an extension repository, meaning an `ext-` repository in the modelcontextprotocol GitHub organization. The OAuth client credentials specification in `ext-auth` is one example. Two rules govern the writing. An extension specification MUST use the same language as the core specification, that is BCP 14, RFC 2119 and RFC 8174. It also SHOULD be worded as if it were part of the core specification. As SEP-2133 is a historical record, check the current MCP specification before drafting.